Seed varieties in a garden supplier's catalog carry codes like `TM-204`. The developer of its ordering assistant added sample inputs to the lookup tool, sent a test request to the Claude API, got a normal response and assumed that the samples were correct. One of them was wrong:

```json
"input_schema": {
  "type": "object",
  "properties": {"code": {"type": "string", "pattern": "^[A-Z]{2}-[0-9]{3}$"}},
  "required": ["code"]
},
"input_examples": [{"code": "tm204"}]
```

Success proved nothing here. The API usually returns a 400 error when an entry in `input_examples` is invalid, but in some cases it skips the check, and a schema containing a `pattern` is one such case. The invalid example then reaches Claude, which is shown examples as patterns for well-formed calls.

The fix is to validate every example against the tool's `input_schema` in the developer's own code and to correct this one to `TM-204`.